**Q: Just started with the Python Agent SDK. I see `SystemMessage` objects in my output. What are they, and why do they look so generic?**

`SystemMessage` is the dataclass for system messages with metadata, and it has two fields:

```python
@dataclass
class SystemMessage:
    subtype: str
    data: dict[str, Any]
```

It looks generic because it serves as the catch-all: message subtypes that have no dataclass of their own arrive as `SystemMessage`. Look at `subtype` to learn what kind of message you have, then read the details from the `data` dict. As one example, with `CLAUDE_CODE_EMIT_SESSION_STATE_EVENTS=1` set, messages whose `subtype` is `session_state_changed` carry the session's state in `message.data["state"]`.